Giving an agent a data file to analyze, a repo to work in or a memory store is handled at the session level in Claude Managed Agents. The timing is part of the design: these items are attached as the session, a stateful interaction with the agent, starts up. The collective name for files, repos and memory stores attached in this way is resources.